**The payments our agent would send are small. Is per-call approval overkill?**

The recommendation for Claude Managed Agents (beta) covers any tool that can move money, such as one for payments, withdrawals, transfers, or payouts: have a person approve each call. Set the tool's permission policy as follows:

```python
"permission_policy": {"type": "always_ask"}
```

Neither alternative fits. `always_allow` lets calls through with no approval, and `auto` leaves the decision to the server, which is not a human checkpoint. If the payment tool is a custom tool, your application is what runs it, so it must not execute a call until a person has approved it. Custom tools default to `always_allow`, so set the policy explicitly.